The closing line of every command-center page in the Claude for Manufacturing plugin takes one of two forms. The Published line gives the dashboard's name and URL. The Offered line tells the user where to place the page, such as "save it over yesterday's", or where the last one lives. A page that should have been a dashboard and was not adds "The dashboard was not updated: [reason]." That fallback never stalls the run and never offers to publish later. The rule covers every page, not only the first in a run.